`attested` and `accepted_risk` belong to different fields of a Security posture activity in the Compliance API Activity Feed. `attested` appears in `action` and signals that an attestation (a person's recorded statement about a security control) was recorded for a control that previously had none. `accepted_risk`, or Accepted risk, appears in `status` and says two things: the control is not in place, and the organization accepts the risk.